**Bringing back a connector that the organization removed**

A Claude Enterprise organization that once enabled a directory connector and later removed it cannot turn it back on by approving the members' Connector Request through the Admin API. An owner has to enable the connector again in claude.ai, which also approves the request. Calling the Approve Connector Request endpoint in this situation returns HTTP 400, and `error.details.error_code` is `connector_previously_removed`. The Connectors API that contains this endpoint is in beta. It is not offered to Claude Platform (Claude Console) organizations or where HIPAA readiness is enabled.